Software can speak under a person's name in a remote session transcript. An app that posts through someone's Slack account produces what may appear as a `user` message, and Claude's answers from that same person's own session may appear that way too. A Claude Enterprise reviewer working with the Compliance API therefore cannot attribute a message to a human merely because it has no `delivery` object, which elsewhere records how a message arrived.